**Q: Our proposal read really well and still scored badly, and honestly none of us could work out why. Does the grant-rfp-writer skill say anything about that?**

It may describe your case. The grant-rfp-writer skill in Anthropic's small-business plugin says the most common scoring failure is a well-written section that answers something near the requirement but not the requirement itself. The fix is to re-read the requirement after drafting and check it literally, phrase by phrase. In the skill's example the requirement is "Describe your approach to maintaining service in occupied facilities," and the bad response is three pages on general maintenance methodology. A response to the actual question covers noise, hours, access, disruption and safety around building users.